Halfway through sending renewal notices, an insurance broker's multi-step agent job was captured in a database backup. The job finished later that day. Now the broker is restoring that backup, taken on release 0.20.0 or later of self-hosted Claude Managed Agents, and doesn't want customers to receive the notices again.

The job is a dynamic workflow run, and the server resumes every dynamic workflow run that was open when the backup was taken. A resumed run can repeat its actions, so the broker must end it before any server starts. The tool for this is `cma-server sched`, which lists and ends runs while no server is running. The documentation in the new release's archive shows how to use it. The broker lists the runs and ends each one that must not continue. With a backup from a release earlier than 0.20.0, this step is skipped.